Ninety minutes between calls is longer than either cache lifetime on the Claude API, so switching a prompt from the 5-minute setting to the 1-hour setting won't carry its cached prefix to the next request. A monitoring script on that cadence can simply take the miss each time. If it needs the prefix cached when the real request arrives, it can instead refresh the entry on a schedule, which Claude prompt caching calls pre-warming the cache.